No request parameter switches Claude to fast speed on Microsoft Foundry. The `speed` field, which opts in on the Claude API, should be omitted there. What matters is the target of the call: a deployment of the standard model, or a deployment of the fast mode model, which produces output tokens at a higher rate. This holds whether Foundry is hosted on Anthropic or hosted on Azure. You can recognize a fast mode model by its ID, which finishes with `-fast`.